The Fireflies connector's tool list in the Claude marketplace includes `fireflies_get_user`, `fireflies_get_usergroups`, `fireflies_get_user_contacts`, `fireflies_list_channels`, `fireflies_get_channel` and `fireflies_get_rule_executions`. It also includes `fred_session_create`, the one listed tool with a `fred_` prefix; every other listed tool starts with `fireflies_`. Fred is the Fireflies AI assistant, which comes with the connector.